Chunking, the step in Retrieval Augmented Generation (RAG) that splits documents into smaller pieces for Claude, can be done in many ways. A document can be divided into equal portions, by its headers and sections, by semantic meaning, or by other strategies. Each approach has tradeoffs, and the developer needs to evaluate them for the specific use case to decide which works best.